**Where `fallbacks` cannot be relied on**

The server-side `fallbacks` parameter, a Claude API beta that re-runs a refused request on a fallback model, has these gaps in coverage:

| Surface | Status |
|---|---|
| Batches API | Rejects the parameter |
| Amazon Bedrock | Unavailable |
| Vertex AI | Unavailable |
| Microsoft Foundry | Unavailable |
| Claude Platform on AWS | Not listed in the docs |

On the four cloud platforms, `BetaRefusalFallbackMiddleware` is registered on the SDK client as the replacement.